# Worked Example: Five Requests and Their Resolutions

The Claude API's beta organization resource for spend limit increase requests, which are requests to raise a spend limit, offers list, get, approve and deny endpoints under `/v1/organizations/spend_limit_increase_requests`. Those endpoints are not the only way a request gets settled, and the request's resolution, either `auto_approval` or `decision`, reflects how it happened. Suppose an organization has five requests, A through E.

**Request A** is pending, and the organization approves it through the Approve Spend Limit Increase Request endpoint:

```
POST /v1/organizations/spend_limit_increase_requests/{spend_limit_increase_request_id}/approve
```

An approve call to the API gives the resolution `decision`.

**Request B** is pending too, but the organization rejects it through the Deny Spend Limit Increase Request endpoint:

```
POST /v1/organizations/spend_limit_increase_requests/{spend_limit_increase_request_id}/deny
```

A deny call also gives `decision`, even though the outcome is the opposite of A's.

**Request C** is resolved by an admin acting in claude.ai. An admin's action there counts as `decision`.

**Request D** is resolved through an action by Anthropic, which again falls under `decision`.

**Request E** is approved automatically under the organization's auto-approval setting. Its resolution is `auto_approval`.

Four of the five requests end up with `decision`, and only E has `auto_approval`. The rule behind the tally is that `auto_approval` is reserved for automatic approval under the organization's setting, and every other resolution is recorded as `decision`.